The board-minutes skill, part of the corporate-legal plugin in Anthropic's claude-for-legal repository, says in its drafting notes that "the hardest part of minutes is deciding how much discussion to capture." It has Claude follow exactly the house format found in the seed documents, from which the user's minutes template was extracted. That format is long-form narrative, action minutes or hybrid. Hybrid minutes give full narrative to major items such as acquisitions, financials and significant approvals, and treat routine items as action-only.